The reference file `bid-comparison.md` belongs to the supplier-quote-request skill in the Claude for Manufacturing plugin, and it covers steps 11 to 13 of that skill. Step 11 is "Ingest each bid", step 12 is "Compare, in code", and step 13 is "Recommend, then record the buyer's decision". Across those steps, the bids that suppliers send back are put into a single record shape, defined in `shared/contracts/supplier-bid.md`. The comparison is computed from records in that shape, and the decision belongs to the buyer.